An on-call engineer who has only the error response from a failed Claude API call can still see which beta name caused it. When the API turns down a request for an experimental feature with a `400` (invalid name, or no organization access), it echoes the offending string, wrapped in backticks, right after the words "Unexpected value(s)". In the response JSON, that text sits in the `message` field of the `error` object:

```json
"message": "Unexpected value(s) `invalid-beta-name` for the `anthropic-beta` header. Please consult our documentation at platform.claude.com/docs or try again without the header."
```